After two bad days, the bucket behind a hotel-booking assistant is reported healthy again. The team is ready to close the incident, but someone asks what became of anything Anthropic tried to write during the failure.

For customer-owned storage on the Claude API, one step remains after recovery. The team confirms the state by getting the bucket with an Admin API key or an `org:admin` token:

```http
GET /v1/organizations/external_storage/{external_storage_id}
anthropic-beta: efs-2026-10-01
```

`status.healthy` reports whether the bucket passed the latest of Anthropic's daily checks that reached a result. Once it reads `true` following a failure, the team tells its Anthropic account team that the bucket is working. The account team can then confirm whether Anthropic has to recover data from the period of the failure. That message belongs on the incident checklist before the ticket is closed.